An office administrator at an architecture studio is asked to produce last spring's bill for the studio's Claude API usage. She takes screenshots of bank statements, but the partners want the actual document.

It is most likely already in a mailbox. After each charge for Claude API and Console usage, Anthropic automatically emails the invoice to the registered billing email address, so nobody has to request it. To locate a past one, she opens the inbox for that address and searches for the subject line "Your receipt from Anthropic." The address matters: if the studio registered a shared finance mailbox for billing, the messages are there and not in her personal inbox. Users with the Admin or Billing role can also get invoices from the Invoice history section of the Console.